**The type behind a container's skill reference changed its name**

Mei builds a spreadsheet-reporting tool in C#. Her logging code reads which Skill a container referred to in beta Messages results, and after an SDK upgrade the compiler could no longer find the type she had declared for that reference.

Version 12.44.0 (2026-08-27) of the Anthropic C# SDK renamed it. The beta Messages type `Anthropic.Models.Beta.Messages.BetaSkill`, the container skill reference with the properties `SkillID`, `Type` and `Version`, became `BetaContainerSkill`. Mei replaces `BetaSkill` with `BetaContainerSkill` wherever she handles that reference.

Her request-building code stays as it is, because the request-side type `BetaSkillParams` kept its name. A blind search-and-replace on "BetaSkill" would break it. The name `BetaSkill` also still exists: since the same release it denotes a different type, the Skill object `Anthropic.Models.Beta.Skills.BetaSkill`.